A Claude for Teachers organization for a US K-12 school or district brings three things at the organization level. The first is one set of K-12 terms and a data processing agreement, accepted once for everyone. The second is the standard Enterprise admin controls: verified domains, SSO (single sign-on), automatic account creation, roles, usage, and the Compliance API. The third is a way to bring existing teacher accounts on the organization's domain into the organization.